# Troubleshooting: stalled streams in Claude Code on Amazon Bedrock

**Symptom.** A Claude Code session on Amazon Bedrock sits on a streaming response that has stopped, and lowering `CLAUDE_STREAM_IDLE_TIMEOUT_MS` to `60000` did not close the connection after a minute.

**Check which watchdogs are running.** A streaming idle watchdog closes a stalled connection after a timeout, and Claude Code has an event-level one and a byte-level one. The event-level watchdog runs for all providers, Bedrock included, unless `CLAUDE_ENABLE_STREAM_WATCHDOG` is `0`. Unset the variable to return to the default, or set `1` to force the watchdog on. The byte-level watchdog does not watch Bedrock `vnd.amazon.eventstream` responses until you opt in with `CLAUDE_ENABLE_BYTE_WATCHDOG_BEDROCK=1`. Opting in also turns on the first-byte deadline, a limit on the wait for the first response byte, for Bedrock streaming requests.

**Check the timeout.** `60000` never took effect. When you set `CLAUDE_STREAM_IDLE_TIMEOUT_MS` yourself, anything under `300000` milliseconds (5 minutes) is raised to that minimum without a message, which leaves room for extended thinking pauses and proxy buffering. At the upper end, the byte-level watchdog uses at most 30 minutes. If `CLAUDE_BYTE_STREAM_IDLE_TIMEOUT_MS` is also set, it wins for the byte-level watchdog.

**Relaunch with debug logs.**

```bash
export CLAUDE_ENABLE_BYTE_WATCHDOG_BEDROCK=1
export CLAUDE_STREAM_IDLE_TIMEOUT_MS=300000
export DEBUG=1
claude
```

`DEBUG=1` does the same thing as the `--debug` flag. Logs go to `~/.claude/debug/<session-id>.txt`, or to the path in `CLAUDE_CODE_DEBUG_LOGS_DIR`. If debug mode did not start, look at the value: only `1`, `true`, `yes` and `on` count, so a `DEBUG=express:*` left over from another tool is ignored.